Charting data in conversation with Claude is available on web or desktop at claude.ai. It has one piece of required context: the CSV file that the user uploads. Once the file is attached, for example a CSV of survey responses, the user asks what is in it, and Claude builds a chart such as a clickable correlation matrix, a grid covering every pair of variables, directly in the conversation.